Two colleagues at a used-car marketplace are each connecting Claude traces to a monitoring tool, and their screens look different. One is asked only for vendor details such as an API key. The other sees boxes for URLs and headers. They suspect one of them is on the wrong page.

Both are looking at the OpenTelemetry destination form in the Claude Console, and the **Provider** field causes the difference. Picking an observability platform from the list makes the Console ask for that platform's details, such as an API key, in place of **OTLP endpoint URL**, **Request headers**, and **Traces endpoint URL**. When the platform is not in the list, the right choice is **Custom**, and those URL and header fields are filled in by hand. The selected provider also determines the value that the Console prefills for **Maximum content size in MB**.